To store custom JSON on a Confluence page, send `{"key","value":<any JSON>}` in a `POST` to `/api/v2/pages/{id}/properties`; a `GET` on that path lists what is already stored. Changing an entry later means a `PUT` to `/api/v2/pages/{id}/properties/{propId}`, which must include `version.number`. Blog posts, comments, attachments and spaces can hold the same kind of arbitrary data. The Confluence Cloud REST API reference in the confluence-api skill of Anthropic's claude-tag-plugins repository calls these entries content properties.